A solar-panel quoting agent gave a roof area that is far too small. Its developer suspects that a lookup returned bad numbers several screens ago, but his terminal doesn't show what the tools received or returned.

The terminal view of the Anthropic CLI's `ant beta:sessions connect` has display keys for inspecting a Claude Managed Agents session. Ctrl+O toggles detail, meaning tool inputs and results, token usage and status events. To have that detail open from the start, he passes `--verbose` or its short form `-v`:

```sh
ant beta:sessions connect sesn_011CZkZAtmR3yMPDzynEDxu7 -v
```

PgUp and PgDn move through the transcript. Scrolling up pauses live following, so the lookup result stays put while he reads it. Pressing End resumes following and brings him back to the agent's current activity.